Amazon Ads Optimizer – Automations.app is a plugin listed in the Claude marketplace on claude.com. Its listing describes a bundle of 12 Amazon Ads skills, each a named capability for a particular advertising task. Together they cover Sponsored Products, Sponsored Brands, display, keyword and ASIN targeting, bids, budgets, ACoS, ROAS and reporting. ACoS stands for advertising cost of sales, ROAS for return on ad spend, and an ASIN is an Amazon product identifier. Among the included skills are `amazon-ads-account-audit`, `amazon-ads-acos-roas` and `amazon-ads-budget-pacing`.